Choosing where a Model Context Protocol (MCP) server runs starts with what it talks to. Remote HTTP is the likely direction for SaaS, REST or GraphQL cloud APIs, and it is also the default for pure computation with no external connection, though either kind of deployment works there. MCPB, a local server bundled with its runtime, is the direction for hardware, OS-level APIs and user-specific state. Local processes, filesystems and desktop apps can take MCPB or local stdio. This mapping comes from the `build-mcp-server` skill in Anthropic's mcp-server-dev plugin.